**New to Claude Code cloud sessions. What is a "cloud environment," and what can I actually control with one?**

Every Claude Code cloud session runs in a cloud environment, which is the set of conditions the session starts with. You can configure four things in it:

- **Network access**: allow or deny what the session can reach.
- **Environment variables**: values set for the session.
- **Network secrets**: stored in the environment, for example an API key that you keep outside the session.
- **A setup script**: it runs before Claude starts working, so you can install dependencies first.

Cloud sessions, and therefore cloud environments, are available on Pro, Max, Ultra, and Team plans, and to Enterprise users whose seat includes Claude Code.